# Credentials for a macOS Zoom Video SDK App

The Zoom plugin is a partner-built Claude plugin for planning, building and debugging Zoom integrations, and it lives in the GitHub repository anthropics/knowledge-work-plugins. Its Video SDK skill includes a reference page on the environment variables of a macOS app built on Zoom's Video SDK.

That page tabulates five variables in two groups. `ZOOM_VIDEO_SDK_KEY`, `ZOOM_VIDEO_SDK_SECRET` and `VIDEO_SDK_TOKEN_ENDPOINT` are required. `VIDEO_SDK_SESSION_NAME` and `VIDEO_SDK_USER_NAME` are marked "Runtime", meaning that they are set while the app runs.

Two of the three required variables are credentials, and a developer finds both in the same place: Zoom Marketplace -> Video SDK app -> App Credentials.

The first, `ZOOM_VIDEO_SDK_KEY`, is marked simply "Yes" in the Required column. The purpose given for it is "Video SDK app credential pair".

The second, `ZOOM_VIDEO_SDK_SECRET`, carries a condition that the key does not. Its Required entry reads "Yes (server only)", so the value is mandatory but belongs on the server rather than in the macOS desktop app. Its purpose is "JWT signing for Video SDK token". A JWT, or JSON Web Token, is a signed token, and the secret is the value used to sign the Video SDK token.

The key and the secret therefore share an origin and are both mandatory, and only the secret is restricted to the server.